**I'm porting a Python script that names projects in cost reports to Go and Java. Are the fields spelled the same?**

They aren't. The match pairs a Usage and Cost Analytics API report row's project ID with the ID and name returned by the Claude Enterprise Analytics API endpoints Get Chat Project Usage or Get Project Usage. The SDKs spell those three fields as follows:

| API field | Java | PHP | C# and Go |
| --- | --- | --- | --- |
| `claude_project_id` | `claudeProjectId` | `claudeProjectID` | `ClaudeProjectID` |
| `project_id` | `projectId` | `projectID` | `ProjectID` |
| `project_name` | `projectName` | `projectName` | `ProjectName` |

Java ends its ID fields in `Id`, while PHP, C# and Go end them in `ID`. C# and Go also capitalize the first letter. Reports grouped by project are in beta, for Claude Enterprise organizations with access to project tags.